Amazon Bedrock AgentCore provides purpose-built services and tools for deploying agents in production and handling dynamic agent workloads. Its capabilities include secure identity management, memory, code interpretation, web automation, gateway and observability. Anthropic's financial services guide to building autonomous AI agents describes these as working together to eliminate the need to manage complex agent infrastructure.